**Why a manually disabled federation rule came back on**

A teammate turns off a federation rule for one workspace without using Terraform, and after the following apply it is enabled again. The Anthropic Terraform provider does this for any workspace that your configuration names in an `anthropic_federation_rule_workspace` resource. `terraform plan` surfaces the difference first, and `terraform apply` reverses it. When the rule has `applies_to_all_workspaces` set to `true`, only the `workspace_ids` list changes, and the rule was enabled there throughout.